The Claude API TypeScript SDK (`@anthropic-ai/sdk`) supports two cost optimization strategies. Prompt caching, turned on with the `cache_control` parameter of `client.messages.create`, lowers what you pay for context that repeats across requests. Token counting, done with `client.messages.countTokens`, measures a request's input before it is sent so that its input cost can be estimated. The first strategy reduces spending on repeated content, and the second tells you ahead of time what the input will cost.